A game studio wants its Claude Code agent to push fixes to a private repository. Tomás, the build engineer, refuses to put a git token inside the agent's container and would rather not decrypt network traffic either.

The custom tools approach suits him. An MCP server or custom tool gives the agent an interface to call, while the authenticated request happens in a service outside the agent's security boundary. In his case, a git MCP server accepts the agent's commands and forwards them to a git proxy running on the host. That proxy adds the authentication and then contacts the remote repository.

This meets both of his conditions. TLS interception is unnecessary, because the external service makes the authenticated request directly. The credentials also stay outside: the agent sees the tool interface and never the token behind it. The same design works for Agent SDK deployments.